A hobbyist named Theo is building a weather display for Claude Code with a radar grid, a photo, a vector map, and an animated effect. Before writing it, he wants to know how large each piece may be.

The display is a mod, a plugin whose `ui.render` hook returns a tree of elements, and each element type has its own size limit:

| Element | Limit |
| :- | :- |
| One `Raster` | 512 columns and 256 rows |
| One `Image` | 255 columns and 255 rows |
| One `Svg`'s `source` | 131,072 characters |
| A `Shader`'s `values` | Eight numbers |

A 600-column radar grid is too wide for one `Raster`, so Theo should scale it to 512 columns or fewer. His map markup must fit in 131,072 characters, and his effect can take at most eight numbers in `values`.